"We already have a corporate root, so why make another?" writes a reviewer at an elevator maintenance firm. The change under review lets claude.ai reach the firm's work-order server, and the reviewer would like one less key to look after.

For the "Your own CA" option of a Claude Enterprise MCP tunnel, the company's certificate authority (CA) must stay out of the deployment. This option hands the CA key to the tunnel stack's setup component, so the key lives where the stack runs. On Kubernetes, anyone who can read the namespace's Secrets can read it. On Docker Compose, anyone who can read `data/` can.

The engineer instead creates a CA for this one tunnel only, in a new, empty directory, and adds it to the tunnel with an Owner. On Kubernetes, the new CA's `ca.crt` and `ca.key` are what go into the `tunnel-ca` Secret.